**A green dashboard over a failed run**

An operations engineer marks each automated ticket-triage run as passed whenever the outcome reads "success". One morning a passed run turns out to contain no usable answer.

In the Python Agent SDK, the `subtype` of a `ResultMessage` is not enough to decide this. The `is_error` flag is always `True` on the `error_*` subtypes, and it can be `True` with `subtype="success"` as well. That happens in three cases, and `stop_reason` separates them: `"refusal"` (the model declined), `"tool_deferred_unavailable"` (a deferred tool was gone when the session resumed), or any other value, meaning Claude Code reported an error in place of a model response. The dashboard should test `is_error` first.

```python
def status(msg):  # msg is a ResultMessage
    if not msg.is_error:
        return "ok"
    if msg.subtype != "success":
        return msg.subtype
    if msg.stop_reason in ("refusal", "tool_deferred_unavailable"):
        return msg.stop_reason
    return "reported_error"
```